`version` in a Skill reference, one entry of `container.skills` in a Claude API Messages request, takes a version ID, the word `latest`, or, for Anthropic Skills only, the catalog version. An epoch-microsecond version saved under the `skills-2025-10-02` beta should be replaced with the version's `id` or with `latest`. This Python value pins a custom Skill by version ID:

```python
container = {
    "skills": [
        {
            "type": "custom",
            "skill_id": "skill_01AbCdEfGhIjKlMnOpQrStUv",
            "version": "skver_01AbCdEfGhIjKlMnOpQrStUv",
        }
    ]
}
```